**Keeping throwaway output out of a Claude Code conversation**

Some side tasks produce a pile of logs, file contents, or search results that nobody needs to look at twice. Claude Code can hand such a task to a worker that has a separate context, so only a summary comes back to the main conversation. Claude does the delegating and gathers what is reported, all without leaving the current session. These in-session workers are called subagents, and they report to whichever conversation spawned them.